At a university research lab, Claude Desktop already reaches models through the lab's own gateway. Henrik, the sysadmin, wants the same route to work from the command line before inviting a pilot group.

When the Enterprise Admin Console's **Connection** page uses a gateway, or an Amazon Bedrock proxy with **Identity provider sign-in (OIDC)** as the **Credential kind**, preparing it for Claude Code takes up to two steps:

1. If developers sign in through the identity provider, register the redirect URI for the terminal.
2. If the sign-in flow is `broker`, allow browser sign-in. Until that is done, Claude Code in the terminal can't use the gateway or proxy.

Henrik's flow is `broker`, so he works through the browser sign-in steps now. He leaves the last one, **Turn on both switches**, until he turns on sign-in from Claude Code.